**What `url_not_allowed` signals in a `limited` environment**

`url_not_allowed` comes back as an error result from `web_fetch` when a Claude Managed Agents session (beta header `managed-agents-2026-04-01`) runs in a cloud environment with `limited` networking and the URL's host is not matched by `allowed_hosts`, the environment's host list. The error is particular to fetching. `web_search` meets the same restriction in a different way: it leaves out any results that come from unmatched hosts.